Fetching company logos over the network is unreliable, according to S&P Global's funding-digest skill in the anthropics/financial-services repository, which needs logos for its one-slide funding summary. By the skill's account, hosted services such as Brandfetch, logo.dev and Google Favicons either demand API keys or get blocked by network restrictions, so it generates logos locally. It singles out one service for an explicit prohibition, describing it as deprecated and consistently failing: Clearbit, at `logo.clearbit.com`.